**The Sent connector for Claude: an overview**

Sent is a connector in the Claude marketplace on claude.com. Through it, Claude can send and manage customer messages on three channels: SMS, WhatsApp and RCS. The listing describes Sent as a way to build and manage production messaging agents and workflows, and it names notifications, reminders, alerts and one-time passcodes (OTP) among the uses.

Access has a defined boundary. According to the listing, Claude can reach only the Sent organization and the Sender Profile that the user authorizes. A Sender Profile is a profile held by the organization in Sent, with a readiness state for its channels.

Beyond sending, the connector covers the records around a messaging operation. Contacts are created from phone numbers, with a limit of 10 per call. Claude can also list, view and delete contacts and check message counts and success rates by channel. Five tools handle contacts: `contacts.create_many`, `contacts.list`, `contacts.get`, `contacts.delete` and `contacts.message_summary`.

Analytics supply aggregate figures: the deliverability rate, message volume over time and total contacts. The corresponding tools are `dashboard.deliverability`, `dashboard.messages_sent` and `dashboard.contacts`.

A further group of features concerns the account itself. Claude can check account details, the balance, onboarding and KYC (know your customer) status, and the tools in this group include `account.get`, `balance.get` and `onboarding.status`. Comments about the connector can be passed to the Sent team with `feedback.send`.